**Stale IDs after a reconnect**

A tabletop game publisher re-approved a rulebook editing assistant, but the assistant's database still holds the publisher's old identifiers. The developer's script skipped the last part of the job.

The publisher is billed through Linked billing (Claude Platform OAuth, beta), and its connection has a refresh token. Relinking such a customer takes three steps:

1. If the customer's user profile shows **Linked**, unlink the customer.
2. Send the customer to approve again with their existing user profile and the same scope, which includes `offline_access`.
3. Save the new `connection_id` (`ocon_…`) and the new OAuth tokens over the earlier ones.

The profile then shows **Linked** again. Step 3 matters because the earlier connection's tokens stopped working at the unlink. Billing is off between the unlink and a successful code exchange, so agree on timing with the customer's Admin or Billing person beforehand.